Drawing an architecture overview for a theater ticketing assistant, a developer adds a box labeled "function index" and a nightly job to clear it. The assumption is that letting Claude look up functions leaves a saved copy of the catalog somewhere.

No such copy remains with the tool search tool on Claude Platform. It is a server-side tool run by Anthropic: the tool definitions in the request are searched in memory on each call, and nothing is stored after the response. The box and the cleanup job can both go. The app sends every definition in the `tools` array on every request, including those marked `defer_loading: true`, next to a search entry such as `tool_search_tool_bm25_20251119`.

The feature is eligible for zero data retention (ZDR), with one exception to keep in mind: restrictions apply to Covered Models. Tool search is available on Claude 4.5 and later models.